The plugin-dev frontmatter reference, part of anthropics/claude-plugins-official, gives three reasons to set `allowed-tools`, the field that controls which tools a Claude Code slash command can use. The first is security, restricting the command to safe operations, as with `Read, Grep` for a read-only command. The second is clarity, documenting the tools the command requires, as with `Bash(git:*), Read`. The third is Bash execution, enabling bash command output.

```yaml
allowed-tools: Read, Grep  # Read-only command
```